Screenshots from forums fill a folder on the laptop of a developer making a wedding-speech drafting tool. Each one claims to show the standing instructions behind Claude Opus 5.5 in the chat app, and no two of them agree. He wants a trustworthy example to study before he writes instructions for his own product.

Guesswork is unnecessary, because Anthropic publishes the text. The system prompt that Claude Opus 5.5 uses on claude.ai and in the Claude apps, meaning the instructions the model is given there, appears in the Claude Platform release notes:

https://platform.claude.com/docs/en/release-notes/system-prompts/claude-opus-5-5

The address ends in `claude-opus-5-5`, so he knows which model version he is reading about. For advice on wording his own prompts, a separate guide called "Prompting Claude Opus 5.5" covers behavioral differences and prompting patterns specific to that model.